**Q: What's a "mod" in claude-code-playground?**

In the anthropics/claude-code-playground repository, a mod is a plugin that either changes what Claude Code does or draws its own UI. The Anthropic DevRel team keeps these in `claude-code/mods/`, and each mod has a folder to itself. That directory sits beside the other Claude Code material in the repository, such as `claude-code/hooks/` and `claude-code/settings/`. Like every other entry there, a mod is provided as-is, with no support and no guarantee that it still works.